**`require_loaded_settings` rollout order**

`require_loaded_settings` has the Claude apps gateway reject most programs other than Claude Code. To avoid disrupting developers, finish these steps in order before enabling it:

1. Developers update Claude Code to v2.1.340 or later.
2. Developers update Claude Desktop to v18.57950.0 or later, and the gateway serves Desktop's configuration.
3. Each policy with Claude Code settings gets the variable below in `env`, followed by an hour's wait so that open sessions load it. On Claude Code before v2.1.340, a prompt asks for approval, and declining exits Claude Code.
4. Developers are told that `claude plugin eval` stops working.

```yaml
env:
  CLAUDE_CODE_GATEWAY_HINT_HEADERS: "1"
```